**Worked example: one Docker container per Managed Agents session**

A team wants each Claude Managed Agents (beta) session to run in a fresh container on its own host and to keep the files that the agent produces. The spawn script setup does this: a poller on the host claims work and calls a script once per work item.

The image comes first. Its base must provide `/bin/bash`, and `curl` serves in the build only to download `ant`.

```dockerfile
FROM your-base-image
ARG ANT_VERSION=2.24.0
ARG TARGETARCH
RUN ARCH=$([ "$TARGETARCH" = "arm64" ] && echo arm64 || echo amd64) && \
    curl -fsSL "https://github.com/anthropics/anthropic-cli/releases/download/v${ANT_VERSION}/ant_${ANT_VERSION}_linux_${ARCH}.tar.gz" \
    | tar -xz -C /usr/local/bin ant
WORKDIR /workspace
VOLUME /workspace
ENTRYPOINT ["ant", "beta:worker", "run"]
```

A container started from this image takes its session details from environment variables, serves that session, and exits.

Next is `spawn.sh`. The claimed work item reaches it as JSON on standard input, and `jq`, which must be installed on the poller host, extracts the secret that Anthropic issued for the session.

```bash
#!/bin/bash
ANTHROPIC_WORK_SECRET="$(jq -r '.secret // empty')"
export ANTHROPIC_WORK_SECRET
mkdir -p "/host/outputs/$ANTHROPIC_SESSION_ID"
exec docker run --rm \
  -e ANTHROPIC_SESSION_ID -e ANTHROPIC_WORK_ID \
  -e ANTHROPIC_ENVIRONMENT_ID -e ANTHROPIC_BASE_URL \
  -e ANTHROPIC_WORK_SECRET \
  -v "/host/outputs/$ANTHROPIC_SESSION_ID":/workspace \
  your-image
```

The team picked `/host/outputs`, though any host directory works. Each session gets a subdirectory mounted at `/workspace`, so the deliverables are still on the host once the container has exited. The downloaded `skills/` tree and intermediate files land there too.

Finally, the team starts the poller:

```bash
ant beta:worker poll --on-work ./spawn.sh
```